**After we upgraded to Sonnet 5, the thinking blocks in our logs have no text in them. Did the model stop reasoning?**

The blank text comes from a display default. On Sonnet 5+, Opus 4.7+, Fable 5/5.1/5.2 and Mythos 5/5.1/5.2, the Claude API omits thinking display unless you opt in, so `block.thinking` is empty. Add `"display": "summarized"` to the `thinking` object to receive summarized thinking text. This Python example uses Claude Opus 5.6, which has the same default:

```python
response = client.messages.create(
    model="claude-opus-5-6",
    max_tokens=16000,
    thinking={"type": "adaptive", "display": "summarized"},
    messages=[{"role": "user", "content": "What is 27 * 453?"}]
)
```